Fewer than 5 results from a Common Room prospecting search is the point at which Claude is instructed to propose loosening the search, specifically by relaxing one of its criteria. The Prospector usage guide in the partner-built Common Room plugin (anthropics/knowledge-work-plugins on GitHub) lists this situation among its common pitfalls under the name "Over-filtering".